An approval check before each desktop action lets a developer stop something Claude has requested during computer use. Only a return value of `True` lets the action through; anything else blocks it, and Claude learns that a person declined. The check is a function named `confirm`, supplied at the moment the computer toolset instance is created and invoked by the SDK ahead of each action. That toolset is in beta in Anthropic's Python and TypeScript SDKs, with Python needing version 1.12.0 or later.